To enumerate an organization's ClaudeTag Slack workspaces, send a GET to /v1/organizations/claude_tag/slack_workspaces. Results come back with cursor pagination, so in Go the value is a `*pagination.PageCursor` holding `anthropic.BetaClaudeTagSlackWorkspace` items. The request options go in an `anthropic.BetaOrganizationClaudeTagSlackWorkspaceListParams` struct. In the Anthropic Go SDK, the beta method for this is `SlackWorkspaces.List` under `client.Beta.Organization.ClaudeTag`.

```go
// params: anthropic.BetaOrganizationClaudeTagSlackWorkspaceListParams
page, err := client.Beta.Organization.ClaudeTag.SlackWorkspaces.List(ctx, params)
```